An admin who has an unscoped Atlassian API token ready and wants Claude Tag working with Jira and Confluence on Atlassian Cloud starts in **Organization settings**, then goes to **Claude Tag** and its **Claude's connectors** tab. Clicking **Add** allows a service to be chosen, and the one to pick is **Jira & Confluence**. **Paste an API key** is already selected and stays that way. The button that leads on to the connect form is **Continue to Jira & Confluence**.